**Could someone share a curl command for retrieving a tunnel certificate from the Claude API?**

*I'd like to check a certificate from my terminal before writing any real code. A copy-paste example would be great.*

Set the `TUNNEL_ID`, `CERTIFICATE_ID` and `ANTHROPIC_API_KEY` shell variables, then run this against the Claude Tunnels API:

```bash
curl https://api.anthropic.com/v1/tunnels/$TUNNEL_ID/certificates/$CERTIFICATE_ID \
    -H 'anthropic-version: 2026-10-21' \
    -H 'anthropic-beta: mcp-tunnels-2026-06-22' \
    -H "Authorization: Bearer $ANTHROPIC_API_KEY"
```

The tunnel ID looks like `tnl_...` and the certificate ID looks like `tcrt_...`. Your API key travels as a bearer token in the `Authorization` header. Leave the `anthropic-beta` line in place, because the Tunnels API requires it; the API is in research preview and may change without a deprecation period.